**Finding new business among current clients**

A head of growth at a multi-office advisory firm has a revenue target and suspects that some of it can come from people the firm already serves. He has no practical way to ask every advisor which clients have recently come into money.

Zocks, an AI assistant for financial advisors sold through the Claude Marketplace, says firms can use it to grow organically from the book they already have, the book being their existing clients. Its listing offers two example searches. One finds every client across the firm who received business sale proceeds this quarter with no review since. The other finds every client who mentioned a friend going through a liquidity event.

The firm can then hand each office a list to act on. Zocks draws on a single client profile built from what clients tell their advisors.